**Q: Haiku tops out at 200K context, right? That's why I chunk long files before classification.**

That limit belongs to Claude Haiku 4.5, which has a 200K-token context window and a 64K-token max output. Claude Haiku 5.5 raises both: 1M tokens of context and 128K tokens of max output. Pricing differs as well. Claude Haiku 4.5 costs $1 per million input tokens and $5 per million output tokens, whereas Claude Haiku 5.5 starts from $0.10 input and from $0.50 output per million tokens. Treat the Haiku 5.5 numbers as starting prices. If your chunk size was chosen to fit 200K tokens, revisit it once you switch to Claude Haiku 5.5.